A financial services firm that wants a Claude agent for a specific workflow can begin from a template and then adjust it to the firm's modeling standards, its data sources, and its review steps. The template already holds the skills, tools, and data connections that the workflow calls for. Anthropic has shipped ten such templates, and its guide to Claude for the financial industry calls them pre-built agent reference architectures.